# Four mistaken beliefs about Claude's web fetch tool

Web fetch lets Claude retrieve webpages and PDFs through the Claude API. From `web_fetch_20260209` on, it supports dynamic filtering, in which Claude 4.6 and later models and Claude Mythos Preview run code to filter a page before it reaches the context.

**"Excluding fetch results cuts my token count."** On `web_fetch_20260318` or later you can send this:

```json
{"type": "web_fetch_20260318", "name": "web_fetch", "response_inclusion": "excluded"}
```

The response then omits the nested `server_tool_use` and result block pairs that a completed code execution call consumed. That helps agentic workflows that never look at raw pages, but token usage doesn't move, because Claude reads the code's output instead of those blocks.

**"With `excluded`, no page content ever comes back."** Two kinds of result are always returned in full: those from direct web fetch calls, and those from code execution calls that paused before finishing. The API keeps them so that you can pass them back in your next request.

**"Fetched pages are cited automatically, as with web search."** Only web search has citations permanently on. For web fetch they are disabled by default, and `"citations": {"enabled": true}` is what lets Claude cite specific passages.

**"Only PDFs can trigger `content_too_large`."** A fetch may return something that is neither text, HTML nor PDF, a ZIP file for example. If the API estimates that such content exceeds the room left in the context window, the result can be a `content_too_large` error too. Fetches that come from dynamic filtering skip this check.